**Q: New to this. If we just feed Claude for Manufacturing a scheduled file export, the data is only as current as the last run, right?**

Right. A scheduled export contract is Tier 7, the last rung of the seven-tier access ladder that the plugin's custom-connector skill uses to choose how to reach a plant system. Its freshness equals the export cadence, so a nightly export is as current as the previous night's run. The build cost is low, and the customer's IT team maintains it. Two catches come with it: the data is not real-time, and the export can silently stop running.